**Advisor tool nudge: when to omit it**

The mid-conversation nudge is a user message urging an executor model to call the advisor tool, a beta Claude API feature for consulting a higher-intelligence advisor model mid-generation. Skip it entirely when the system prompt already contains restraint language, for example "reserve the advisor for genuine uncertainty". The nudge pushes toward an advisor call while such a system prompt asks for sparing use, and the two instructions conflict.